Proposals and lifecycle stages each have dedicated tools in a Claude marketplace plugin for enterprise data context. On the proposal side there are `propose_create_glossary_term`, `list_pending_proposals` and `accept_or_reject_proposals`. Lifecycle stages appear in `list_lifecycle_stages` and in `propose_lifecycle_stage`, whose name touches both topics. The MCP server that provides all five to AI agents is DataHub's.